**Q: We're running a multi-site study. My understanding is that under the NIH/FDA clinical trial protocol template only the lead institution needs a federal assurance. Is that right?**

No. The NIH/FDA template, bundled with Anthropic's clinical-trial-protocol skill, says in its Statement of Compliance instructions that each engaged institution must have a current Federal-Wide Assurance (FWA). The FWA is issued by the Office for Human Research Protections (OHRP). Each engaged institution must also provide the protocol, the associated informed consent documents and the recruitment materials for review and approval by an appropriate Institutional Review Board (IRB) or Ethics Committee (EC), and that body must be registered with OHRP. Amendments to the protocol or consent materials likewise need approval before they are implemented.